When an agent's tools should reach package registries and code hosts only, choose limited networking and allow package managers. In Terraform, those settings are nested under `config`, `cloud`, `networking` and `limited`:

```hcl
resource "anthropic_beta_environment" "sandbox" {
  name = "quickstart"

  config = {
    cloud = {
      networking = {
        limited = {
          allow_package_managers = true
        }
      }
    }
  }
}
```

The result is an isolated cloud container for the tools of a Claude Managed Agents agent. Its resource type in the beta Anthropic Terraform provider is `anthropic_beta_environment`.